**Contact sales** is what the Claude Console's **Rate limits** page shows a Claude Platform on AWS user in place of the **Request higher limits** button. It has two possible causes. The signed-in IAM principal may lack `aws-external-anthropic:ListAccountRateLimitIncreaseRequests`, and in that case the page gives no error message. Alternatively, the organization may have HIPAA readiness enabled, a Zero Data Retention (ZDR) arrangement, or customer-managed encryption keys (CMEK) turned on. Each of those three rules out the form, whatever IAM actions are granted.